**Cleaning up old messages, and a tool change vanishes**

A logistics dispatcher agent has been carrying its full history ever since a route-optimization job was still running when the conversation was first summarized. Partway through that history, a `tool_addition` block gave the agent a customs lookup tool. The developer wants to know when trimming is safe.

On the Claude API, threshold compaction (beta, `compact_20260112` edit) can write more than one `compaction` block over a long conversation. Messages kept for a running async tool call can be dropped when a later block meets two conditions: it has a summary, and no call was running at it (no call's latest `tool_result` before it has `status: "running"`). The end of the job alone is not enough.

At that point all messages before the later block can go. Dropping them also undoes any `tool_addition` or `tool_removal` block among them, so the addition of the customs tool is undone too.